**Our environment has `CLAUDE_CODE_DISABLE_EXPERIMENTAL_BETAS` set. I figured I could add `ENABLE_TOOL_SEARCH=true` in my agent code to get tool search back. Will that work?**

No. When `CLAUDE_CODE_DISABLE_EXPERIMENTAL_BETAS` is set, the Claude Agent SDK keeps tool search off, so tools aren't discovered and loaded on demand, and setting `ENABLE_TOOL_SEARCH` yourself can't override it. The route that exists is at the organization level: on Claude Code v2.1.227 or later, your organization can use managed settings to keep tool search on while that variable is set. Whether this override applies depends on how you sign in and how you connect, so it isn't available in every setup.